To hold costs down, a volunteer who maintains a hiking trail report summarizer has been trimming his worked examples, and he fears that keeping them would mean tagging every paragraph for reuse.

Prompt caching in the Claude Messages API needs less than that. Static content (tool definitions, system instructions, context and examples) goes at the beginning of the prompt, and `cache_control` marks where the reusable part ends. That single breakpoint can stand alone, because automatic prefix checking finds the longest prefix that a prior request already wrote to the cache. With the Python SDK:

```python
client = anthropic.Anthropic()

response = client.messages.create(
    model="claude-opus-5-6",
    max_tokens=1024,
    system=[
        {"type": "text", "text": instructions},
        {"type": "text", "text": trail_background},
        {"type": "text", "text": examples, "cache_control": {"type": "ephemeral"}},
    ],
    messages=[{"role": "user", "content": new_report}],
)
```

The prefix must reach the model's minimum cacheable length, which is 512 tokens for Claude Opus 5.6 on the Claude API.